**A cited quote isn't in the document. Can I bounce the answer back?**

*My Claude Managed Agents Q&A agent cites passages, and it consults an advisor mid-turn. Am I breaking the "no second pass" advice with either the retry or the advisor?*

Neither breaks it. For a one-question-at-a-time agent on Managed Agents (beta), the discouraged passes are extra agents, sessions or model calls that check, vote on or redo an answer. A check in your application code that calls no model, like confirming each cited quote appears word for word in the document, is fine. When an answer fails, you can send it back to the same session, a few times at most. An advisor that the agent consults mid-turn is a separate design choice and doesn't count as an extra pass.